**The Approval Block of the Modernization Brief**

The Approval Block is section 8, the last section of the Modernization Brief that the code-modernization plugin's `/code-modernization:modernize-brief` command writes. It has blanks for the approver's name and the date, followed by a line that offers two scopes of approval: "Phase 1 only" or "Full plan".

```
Approved by: ________________  Date: __________
Approval covers: Phase 1 only | Full plan
```